Reusing an earlier session isn't allowed while testing Keycloak as the authorization server for a self-hosted Claude Managed Agents deployment, and neither is a credential that holds only some of the scopes. An administrator who changes the **Custom audience mapping** value, calls a tool, restores the value, and calls again needs two separate sessions. The rule for all such tool calls in realm testing is a new session every time, plus a vault credential that has every scope.